**The scope of a `sub` value**

A `sub` value in a Sign in with Claude (beta) ID token belongs to a pair: one person and one OAuth app. Each time that person signs in to the same app, the claim comes back unchanged, which makes it suitable for storing on an account. A different OAuth app receives a different value for that person. Apps registered by the same developer are no exception, so a test app and a production app never see the same `sub` for one user.